**Some of our users manage several workspaces in our product and have more than one Claude login. How do we keep them from pairing the wrong two in Linked billing?**

Handle each side in your own interface. For your product's side, show which account is being linked right beside the button that starts the link. For the Claude side, ask the customer to check the Claude account that the approval page displays before they approve. Also tell them who can complete the step: approval takes a person with the Admin or Billing role in the customer's Claude organization. The code exchange response doesn't say which organization was linked, so these prompts matter. Linked billing is a beta feature of Claude Platform OAuth.